Dmitri, a retired machinist, follows a dozen industrial companies that he might invest in one day. He wants to group them in one list, add names as he hears of them and throw out an old list he no longer reads. The Webull plugin for Claude, which connects a Webull account to Claude, includes three watchlist tools whose names match those chores: `create_watchlist`, `add_watchlist_instruments` and `delete_watchlist`. The Webull listing in the Claude marketplace says that users can manage their watchlists without leaving the chat. Dmitri therefore works in natural conversation: with his account connected, he asks Claude to create a watchlist, asks it to add instruments to that list and asks it to delete the one he has finished with.